**Hundreds of our laptops each run their own copy of an MCP server that does nothing but call a SaaS product's API. Is there a saner setup?**

Yes: deploy it centrally as a remote server. A Model Context Protocol (MCP) server that only wraps a SaaS API needs no local access, so it has no reason to run as a process on every laptop. With a centrally managed remote deployment, administrators have one instance to patch, audit and control instead of hundreds. Apply the same question to every server in the fleet: does it require access to the user's machine? Where it doesn't, move it. Bear in mind that deploying and hardening remote or hosted MCP servers is a different topic from local server security, with different controls.